**Using jump hosts, certificate host keys and GSSAPI with Claude Desktop**

A team whose hosts rely on `ProxyJump`, certificate host keys or GSSAPI authentication gets those settings in Claude Desktop SSH remote sessions when the connection goes through the OpenSSH client on the device. They work because `ssh` reads the host's entry on its own. That doesn't widen the set of destinations, since the resolved hostname still has to be the one that passed `sshHostAllowlist`. The entry in question lives in the user's `~/.ssh/config`.